Quickchat AI, a plugin in the Claude marketplace for building customer support AI Agents, can also deploy the agent it builds. Its marketplace listing names seven places where the agent can go live: the user's own site, WhatsApp, Discord, Telegram, Instagram, Slack or email. The agent itself is built from the user's website and can be tried with a real customer question.